# Code review: a feature report that misses blanket grants

**Context.** This Python function processes rows from the Claude API's List RBAC Role Permissions endpoint (beta API reference; Claude Enterprise organizations only). Its job is to report which product features a role can use.

```python
def role_features(rows):
    return {
        row["action"]
        for row in rows
        if row["resource"]["type"] == "organization"
    }
```

**Comment 1: not every action here is a feature.** A grant on an `organization` resource carries a product-feature entitlement such as `chat`, an admin-panel permission entitlement (`permission_*`), or a blanket capability-access mode. The function mixes all three into one set.

**Comment 2: blanket rows must be expanded.** A role with a `capability_access_all` or `capability_access_all_ga` row holds every product-feature entitlement that the row covers. Treating the row as one opaque string under-reports the role's effective access.

**Comment 3: respect the limits of each mode.** `capability_access_all` covers all product-feature entitlements but one: `inference_hooks_inspection`, which a role holds only through a row of its own. `capability_access_all_ga` is narrower and covers the subset of those entitlements for stable features, as that subset stands when the permission is checked. Model-access entitlements come with neither mode.

**Suggested rewrite.** The caller supplies its own sets of product features and stable features.

```python
def role_features(rows, all_features, stable_features):
    blanket = all_features - {"inference_hooks_inspection"}
    granted = set()
    for row in rows:
        if row["resource"]["type"] != "organization":
            continue
        action = row["action"]
        if action == "capability_access_all":
            granted |= blanket
        elif action == "capability_access_all_ga":
            granted |= blanket & stable_features
        elif action in all_features:
            granted.add(action)
    return granted
```

Keep `stable_features` current, because the stable subset is evaluated at permission-check time.